Priya builds internal tools for a travel agency. Her agent fills in booking forms on supplier websites, and she wants it to aim at the "passenger name" box itself, not at a spot on the screen where that box happens to be.

The browser use tool on the Claude Platform addresses this. It extends computer use, which lets an agent click, type, and scroll from a screenshot, to the web. Alongside the screenshot, the agent reads the structure of the page and acts on a specific field or button rather than a position on screen. The tool uses the same multi-action turns as the updated computer use tool, meaning several actions per turn instead of one per model call. Anthropic says the added page structure lets agents target web elements more reliably than with pixels alone.